**Is prefetching tool results for a Claude agent a free win?**

*Question from an experienced engineer:* I run the predictable tools up front and put their results in the first user turn of my Claude API agent. Fewer calls, so strictly faster. No need to benchmark, right?

**Answer:** Benchmark it, because prefetching has two side effects. The prefetched results add input tokens to the calls that remain. Also, the first call may now think before producing its first output. Take these measurements before and after the change:

- the typical wait
- the slow tail, meaning the slowest runs
- the time to first visible output, if anyone waits on it

The last one matters when a person watches the screen, since removing calls does not guarantee that something appears sooner.